**A second way to name a Claude model on Amazon Bedrock**

Amazon Bedrock accepts a longer identifier as an alternative to the short prefixed one, such as `global.anthropic.claude-opus-5-6` for Claude Opus 5.6. The longer form spells out the region and the account ID, and ends with `inference-profile/` followed by the short identifier:

```text
arn:aws:bedrock:{region}:{account-id}:inference-profile/{inference-profile-id}
```

That string is the full ARN of the inference profile, and a `bedrock-runtime` request can carry either it or the inference profile ID.